A genealogy app saves each chat so that hobbyists can return to it. One user started a long archive search, quit the app, and reopened the conversation a week later. Claude seemed stuck, waiting on a search whose worker had long since been shut down.

Nothing was rejected, because the Claude API never requires an async tool call to end. An async call reports `running` until the application sends a final result. In the saved history, the search's latest result still said `running`, so Claude could wait for a result that would never arrive.

Whenever the app stops work on a conversation, such as on a cancel or a process shutdown, it should check each open call. If the real outcome can still be delivered, the app sends that. Otherwise it ends the call with a `failed` result in `messages`, and it stops the underlying search in its own code.